Gareth's team at a sports equipment company works with AWS credentials and has no Anthropic API key in its pipeline. He still needs to set up an agent job from a shell script.

Claude Platform on AWS serves the Create Deployment endpoint of Claude Managed Agents (beta) at a regional AWS address. The request is signed with AWS SigV4 instead of carrying an Anthropic API key:

```bash
curl https://aws-external-anthropic.$AWS_REGION.api.aws/v1/deployments \
    -H 'Content-Type: application/json' \
    -H 'anthropic-version: 2026-10-21' \
    -H 'anthropic-beta: managed-agents-2026-04-01' \
    --aws-sigv4 "aws:amz:$AWS_REGION:aws-external-anthropic" \
    --user "$AWS_ACCESS_KEY_ID:$AWS_SECRET_ACCESS_KEY" \
    -H "x-amz-security-token: $AWS_SESSION_TOKEN" \
    -H "anthropic-workspace-id: $ANTHROPIC_AWS_WORKSPACE_ID" \
    -d '{
          "agent": {"id": "agent_011CZkYpogX7uDKUyvBTophP", "type": "agent"},
          "environment_id": "env_011CZkZ9X2dpNyB7HsEFoRfW",
          "initial_events": [{"type": "user.message",
            "content": [{"type": "text", "text": "List low-stock items."}]}],
          "name": "Stock check"
        }'
```

The region appears twice, in the hostname and in the `--aws-sigv4` string. `--user` supplies the access key ID and secret, `x-amz-security-token` carries the session token, and `anthropic-workspace-id` names the workspace.